Yusuf, a student writing his first client, has received a server's request for a GitHub username and for a model's answer to a geography question. He has both answers and wants to see what a correct reply looks like.

In the Model Context Protocol (MCP) 2026-07-28 schema, the reply is an `InputResponses` map, with each result placed under the key of the original request:

```json
{
  "github_login": {
    "action": "accept",
    "content": { "name": "octocat" }
  },
  "capital_of_france": {
    "role": "assistant",
    "content": { "type": "text", "text": "The capital of France is Paris." },
    "model": "claude-3-sonnet-20240307",
    "stopReason": "endTurn"
  }
}
```

The two values differ in shape. The `elicitation/create` answer has `action` set to `"accept"` and the user's data in `content`. The `sampling/createMessage` answer has `role`, `content`, `model` and `stopReason`. Yusuf builds each value to match its request's method.